An uncontrolled shop copy with two revisions circulating, a tool-change interval chosen for another material, and a lapsed calibration that nothing flagged are all root causes. On the surface they show up as an operator who misread the print, a worn tool, and a gage that read wrong, respectively. These three pairings are the examples that the Claude for Manufacturing plugin's root-cause-capa skill uses in its reference on candidates and the 8D to separate symptom from cause.